# Forum answer: "Where can I put a comment alongside my tool results?"

> My app on the Claude API runs its own tools. I want to tell Claude to answer briefly once it has the results. Where does that sentence go?

The position matters, and in one case there is no allowed position.

A separate message in between does not work. The `user` message with your `tool_result` blocks has to sit directly after the `assistant` message containing the matching `tool_use` blocks. If you see "tool_use ids were found without tool_result blocks immediately after", check how your results are formatted. For async tools, the adjacency rule covers only the first `tool_result` of a call, and subsequent blocks for that call belong in later messages.

The top of the results message does not work either. Text ahead of a `tool_result`, such as `{"type": "text", "text": "Here are the results:"}`, produces a 400 error. Put every result first and the sentence last:

```json
{
  "role": "user",
  "content": [
    { "type": "tool_result", "tool_use_id": "toolu_01", "content": "3 seats left" },
    { "type": "text", "text": "Please keep the answer short." }
  ]
}
```

That layout is correct when the assistant turn called client tools alone. Suppose the turn also called a server tool, one that Claude runs internally, and its result block has not appeared yet. Your message must then consist of `tool_result` blocks and nothing more. Text after them ends the turn early, and when Claude called the server tool directly, the request fails with a 400 error that names the unresolved tool.

Check the rest of the request too. Keep the earlier messages, append the response's `content` as the `assistant` message without editing it, answer each `tool_use` block even when its tool failed, and resend the `tools` from the first request.